**A required Claude Approvals check that ends neutral**

A **Claude Approvals** check can be required on a repository's default branch and still finish as neutral, which GitHub treats as a pass. The requirement then gets satisfied without any approval rule behind it. Neutral is the normal outcome when two conditions hold together: the repository has no policy file (`.claude/approvals.yml`), and the shared organization-wide rules are disabled because the **Organization policy** switch is off.